# Briefing: what redesign cost Translation B in the run1-toml migration

**Background.** A difference report in Anthropic's code-migration-kit-with-claude-code repository compared two TypeScript versions of toml 0.10.2's `encoder.py`. Translation A obeyed a rulebook whose section S0 says "translating, not improving" and forbids deletion. Translation B, a scratch baseline, made its own choices. Four of those choices are summarized here.

**Dispatch table: rulebook right.** A kept `dump_funcs` as a `Map<string|Function, DumpFunc>` keyed by `_py_type` tags and constructors, which subclasses mutate as they do in Python. B folded it into a `switch` in `dumpValue`. `TomlNumpyEncoder` was dropped entirely, and `TomlPreserveCommentEncoder` came to rely on a duck-typed `isCommentValue` that treats any leaf object with a `dump` function as a comment. The report called the table a load-bearing extension point. Type-keyed dicts had no rulebook mapping, so it said A's invented one should be canonized (Amendment 5).

**Datetimes: rulebook right, decisively.** Rulebook section S2 says "do NOT use JS Date". B used it anyway and lost four behaviors: non-UTC offsets were rebased, naive datetimes became impossible, date-only and time-only types could not be represented, and the `_dump_time` local-time rule disappeared. A's tz.ts class stubs could reproduce Python's offset and naive outputs.

**Nested inline tables: rulebook right.** Python emits `t = { a = { x = 1 }\n, b = 2 }`, invalid because of the newline, and A copied that behavior. B's `dumpInlineTable` emitted valid TOML. The report agreed this is what the library should do, but placed the fix after parity (Amendment 1).

**Dead code: both defensible.** B removed the `u`-prefix strip that A had ported 1:1. The code was provably dead in both versions. According to the report, retaining it only preserves line alignment for diff debugging, and S0's blanket deletion ban was doing low-value work in this case.